# How to prepare and track the outside-counsel briefing for a foreign hire

These steps follow the international-expansion skill in the employment-legal plugin of Anthropic's claude-for-legal repository.

1. **State counsel's job.** The skill tells Claude to spell out each function's tasks and legal's specific questions instead of writing something like "loop in finance." For outside counsel, the tasks are advising on the local employment framework for this role and headcount, reviewing or drafting the employment agreement, and flagging structural issues.
2. **Fill in the opening.** Give the number of hires, country, start date, roles, 12-month target headcount and preferred structure: employer of record (EOR), entity or undecided, subject to outside counsel's advice and tax counsel.
3. **Set the answer format.** Request answers as questions with cites to primary law, not a reference table, so changes can be tracked over time.
4. **Keep each item specific.** The termination item, for instance, covers notice and severance obligations and the documentation standard to establish from day one. It also asks how hard termination is in practice, naming protected-cause standards, social-selection rules in RIFs (reductions in force) and reasonable-notice common-law exposure.
5. **Send it at the start.** The briefing is the agenda for the engagement and should not be asked piecemeal.
6. **Log it once.** In the expansion tracker, a YAML file that persists across sessions, the briefing is a single open item with the full agenda in its questions field:

```yaml
open_items:
  - id: 1
    category: outside-counsel
    item: "Outside counsel briefing request"
    owner: "Outside Counsel"
    status: open
    due: null
    questions:
      - "[full briefing agenda]"
    notes: ""
```

A jurisdiction the team has asked about before still gets the briefing, as a currency check.